# Decision guide: choosing an Amazon Bedrock client in the Claude Rust SDK

The Claude API Rust SDK gives every supported cloud platform a Cargo feature and a dedicated client under `anthropic::platforms`. For Amazon Bedrock, enable the feature first:

```bash
cargo add anthropic --features bedrock
```

**Which module?** Two modules serve Bedrock: `bedrock_mantle` and `bedrock`. A `bedrock_mantle` client is built like this:

```rust
let client = anthropic::platforms::bedrock_mantle::ClientBuilder::from_env()
    .region("us-east-1")
    .build()?;
```

If the model is offered on `bedrock-runtime` only, as Claude Opus 5.6 is, use `anthropic::platforms::bedrock` instead. Setup for any platform module is shown in the crate at `src/platforms/<module>/mod.rs`; an installed crate's code sits under `~/.cargo/registry/src/`.

**Which constructor?** Pick the platform's `Client::from_env()` or `ClientBuilder::from_env()`. Both locate the default AWS credentials (or Google credentials, on a Google platform). The builder form lets you chain settings such as `region`. `Client::builder()` performs no credential lookup at all.

**Is an extra header needed?** For Claude 4.6 and earlier on Bedrock, set `anthropic-version` on the call. Pinning an older Rust release is not an option, since none exists for this purpose. The value depends on the module:

| Situation (Claude 4.6 and earlier) | Add to the call |
|---|---|
| Amazon Bedrock in general | `.header("anthropic-version", "bedrock-2023-05-31")` |
| With `bedrock_mantle` | `.header("anthropic-version", "2023-06-01")` |